**I parsed `plugin_warnings` as a flat list of messages and my code broke. How is it nested?**

There are two levels. In the report from Validate Plugin Marketplace Archive (`POST /v1/organizations/plugin_marketplaces/validate_archive`, Plugins API, Claude Enterprise organizations only), each entry names a plugin and holds a `warnings` array. The reference example gives each warning an `error_code` and a `message`:

```json
"plugin_warnings": [
  {
    "name": "name",
    "warnings": [
      {
        "error_code": "marketplace_sync_zipball_symlink_dangling",
        "message": "message"
      }
    ]
  }
]
```

`marketplace_sync_zipball_symlink_dangling` is a sample warning code. `name` matches the plugin's entry in `marketplace.json`. However many warnings appear, they never make `valid` false.